**Q: I thought Claude's memory was handled entirely on Anthropic's side. Why does the Claude Cookbook memory notebook make me create a handler object?**

A: The memory tool (`memory_20250818`) is a file-based system with a client-side implementation, which gives you full control over it. In this Python notebook, the client-side piece is `MemoryToolHandler`, imported from `memory_tool` and created with a base path of `./demo_memory`. The conversation helpers come from a separate module, `memory_demo.demo_helpers`:

```python
from memory_demo.demo_helpers import (
    run_conversation_loop,
    run_conversation_turn,
    print_context_management_info,
)
from memory_tool import MemoryToolHandler

memory = MemoryToolHandler(base_path="./demo_memory")
```

The resulting `memory` object is later passed to `run_conversation_loop()` as `memory_handler=memory`. That helper calls Claude's API with the memory tool enabled and executes the memory operations that Claude requests.